**Design note: one user profile per customer across the Claude API, Bedrock and Google Cloud**

**Context.** Our product serves end customers on the Claude API today, from one Anthropic organization. A second organization covers our internal usage. We are adding Amazon Bedrock and Claude Models on Google Cloud (Google managed), and we want requests on both attributed to customers through user profiles.

**Decision.** All profiles will be created in the organization that already serves customers on the Claude API. We rejected a new organization per cloud, and we rejected the internal-usage organization, because Anthropic's guidance rules out both. Each customer will keep a single profile and a single ID on the Claude API and both clouds. The same rule would hold if we later added Microsoft Foundry.

**Access type.** Neither cloud forces a choice here, since both accept `application` and `passthrough` profiles.

**Linking.** We can't undo a link to an AWS account or a Google Cloud project ourselves, so the organization is settled before any link is made. On Bedrock, an account that needs Enterprise Frontier Safeguards or zero data retention has its link started from AWS, with instructions from the Anthropic account team. Other accounts are linked in the Verification Portal and then reported to the account team.

**Implementation.** Each platform sets its own rules for the holding organization, the required links, and the ID's location in a request. Claude Code's `/claude-api user-profiles` subcommand will write code that positions the ID correctly. It performs no linking, so we track that work separately.